**Storage destination and stack after a bucket name conflict**

A storage destination is the entry that you connect in the Claude Console for your customer-owned bucket under Enterprise Frontier Safeguards (EFS, in beta). When the CloudFormation deploy for it fails because the bucket name is taken, the destination has to be replaced. Delete the failed stack and the storage destination, then connect a new storage destination with another bucket name.